**The agent's MCP server entry under workload authorization grants**

An MCP server entry is the declaration that tells an agent in self-hosted Claude Managed Agents which MCP server it calls. Workload authorization grants (WAG), a beta feature in which your server obtains an OAuth access token for each agent, expect this entry on the agent and not on the session. The agent's developer includes the MCP server's toolset and its exact URL, and adds no `auth` field. Every agent that calls the MCP server goes through this setup individually.